A small web agency uses a quoting assistant on Claude Sonnet 5.6 to scope client jobs. Asked how long a site redesign will take, it gives a figure far too short for two human designers, and its plan has no schedule and no waiting period for the rollout.

The figure reflects who the model assumes is working. The API adds a note to the system prompt that tells Claude Sonnet 5.6 its approximate writing speed, and the model uses that speed for rough time estimates. For a task it's given, the estimate usually assumes that the model does the work itself. Its plans might also omit timelines and waiting periods.

The agency's prompt should ask for a timeline and say who will do the work:

```text
Give a timeline for this redesign. Two designers on our staff will do the work.
```